**Why an accepted MCP proposal may not be Final yet**

A vote of the Core Maintainers does not by itself finish a Model Context Protocol (MCP) proposal that adds or changes observable protocol behavior. The author of such a Standards Track SEP (Specification Enhancement Proposal) also needs work in github.com/modelcontextprotocol/conformance. A test scenario has to exist there, carry the SEP's number as a tag, and target the draft spec-version tag of that repository. A traceability file has to accompany it, and the scenario has to pass when run against the reference implementation. This condition for `final` status is the conformance test requirement.